**Is there a switch to stop images and PDFs from loading by URL for a self-hosted Claude Managed Agents server?**

Yes, but it lives in the Claude Console. An organization admin can turn off images and PDFs by URL there. The change has to be made in the organization that owns the Developer API key your server uses, so confirm which organization that is first.

Consider the scope before flipping it: the setting covers every application in that organization, including ones unrelated to your Managed Agents server. It's the relevant control because the server's own web and MCP settings don't govern images and documents sent by URL, which the Claude API can load from any site even with web tools off.